**Q: I've never used Endor Labs' command-line tool. If I add their plugin to Claude Code, do I still need to install and configure that tool myself first?**

No, the plugin is built to do that work. The tool is called endorctl, the Endor Labs CLI (command-line interface), and the Endor Labs Agent Kit plugin for Claude Code automates three steps for it: installation, authentication, and configuration. The plugin, listed in the Claude marketplace as `ai-plugins`, gets endorctl onto your machine, signs it in to Endor Labs, and sets it up so that security scans can be run from your coding environment.